**We call Claude Opus 4.5 through AWS and Google Cloud. Whose calendar counts?**

*I assumed any cloud deployment follows the cloud vendor's schedule instead of Anthropic's.*

That depends on who operates the platform, and both AWS and Google Cloud have offerings of each kind. When Anthropic announced the Claude Opus 4.5 retirement on November 23, 2026, the January 22, 2027 date covered the Claude API, Claude Platform on AWS and Claude Models on Google Cloud (Anthropic managed). Anthropic operates all three.

Amazon Bedrock and Claude Models on Google Cloud (Google managed) are partner-operated. They set their own retirement dates, so check their model tables. Work out which product each of your deployments uses, and look up the date yourself instead of waiting for an email.